**Q: On my Mac I live in Ghostty, but Claude Code links from our dashboard keep popping up in Terminal.app. Which setting changes that?**

You can fix this without editing a setting. On macOS, Claude Code remembers the terminal from your most recent interactive session and reuses it when a `claude-cli://` deep link (a URL that opens Claude Code in a new terminal window) is clicked.

Open Ghostty and start Claude Code there once:

```bash
claude
```

The next deep link will open in Ghostty. The terminals supported on macOS are iTerm2, Ghostty, kitty, Alacritty, WezTerm, and Terminal.app. Because the choice follows your most recent interactive session, repeat this step whenever you want links to move to a different one of those terminals.